Ten questions were requested, but a pub-trivia generator sometimes displays only the later ones. Its Rust code posts the request to the agent and starts listening afterwards.

That order loses events. A Claude Managed Agents (beta) event stream delivers only what happens after it is opened, so anything emitted between sending and opening can be missed. Reverse the two steps: open the stream, send the message, then read.

```rust
use anthropic::types::beta::sessions::events::{BetaManagedAgentsEventParams, EventSendParams};

let events = client.beta().sessions().events();
let mut stream = events.stream(&session.id).await?;

let message = BetaManagedAgentsEventParams::user_message("Write ten geography questions");
events
    .send(EventSendParams::builder().session_id(&session.id).events([message]).build())
    .await?;

while let Some(event) = stream.try_next().await? {
    // match on event
}
```

Should the stream end or `try_next()` fail mid-turn, open it again, read the history with `events.list(&session.id).auto_pager()`, and skip the event IDs already handled.